Repeated eval trials are how the Claude Cookbook's cost optimization guide (August 9, 2026) handles the nondeterminism of agent loops on the Claude API. The same configuration can pass a different number of tasks, and miss different ones, from one run to the next; in the guide's saved run Haiku scored 7/10 and then 4/10 on the same ten claims. For a production workload, the advice is to run enough trials to shrink the error bars until adjacent configurations stop trading places between runs.